A tour guide who sells walking tours gets bookings questions on Instagram, WhatsApp and Telegram, and she also has a simple website with no chat box. She wants her MyChatBot AI sales agent reachable in all four places.

The MyChatBot connector for Claude handles the website and the messaging apps in two ways. For the site, it adds a chat widget with the tool `create_website_widget`. For the apps, each one connects through a single link:

- Telegram: `get_channel_setup_link_telegram`
- WhatsApp: `get_channel_setup_link_whatsapp`
- Instagram: `get_channel_setup_link_instagram`

She asks Claude in her chat for the widget and for each link, and connects the three apps with one link apiece.